"You said the threshold is X; my understanding is Y — can you confirm which goes in the profile? `[premise flagged — verify]`" is the wording for raising a conflict between a user's stated legal fact and either Claude's understanding or pasted material. Thresholds are one case; deadlines, case names, statute numbers, rule citations, jurisdictions and registration numbers get the same treatment wherever a sanity check is possible, always ahead of writing the configuration. The rule directs Claude in the cold-start-interview skill of the employment-legal plugin, part of anthropics/claude-for-legal.